Role-based access with fine-grained permissioning is one of the controls in Anthropic's Claude Enterprise plan. It lets an organization designate a primary owner for its workspace, which Anthropic says enhances security and information management. Anthropic listed it in the plan's September 10, 2024 announcement alongside single sign-on (SSO) and domain capture, audit logs, and System for Cross-domain Identity Management (SCIM).